High-volume document review is one of the key indicators that Claude is a good fit for legal summarization. Claude can work through and summarize very large sets of legal documents rapidly, which significantly lowers the time and the expense that manual review demands. The benefit is particularly valuable in due diligence, contract analysis, and litigation discovery, three tasks in which efficiency is crucial.